Halfway through streaming a long article draft, Jonas's writing tool receives a refusal. The reader has already seen two paragraphs, and Jonas wants his retry on another model to carry on from them.

The beta Claude Messages API allows this when the retry redeems a `fallback_credit_token`, the code from a refusal's `stop_details` that bills the retry's cache-creation tokens for the previously warm prefix at the cache-read rate. The retry normally repeats the same request body, but it may add one appended `assistant` message. Its content is the partial text, with trailing whitespace stripped from the final text block, and any paired server-tool blocks streamed before the refusal.

```json
{"role": "assistant", "content": "The partial text streamed so far"}
```

This appended-assistant form is not available for requests with `output_format` set or forced `tool_choice`. The other redemption conditions still hold, including the 5-minute limit.